The `/first-week-plan` skill, an example that an HR team creates and saves in Claude, starts by asking for four inputs: the new hire's name, role, location, and start date. A skill is a saved set of instructions for one task, and collecting these details is step one of this skill's instructions in Claude Academy's HR tutorial. The location matters later, because the plan draws on the leave addendum that applies to that place.